**Q: I'm writing an MCP client and was about to hard-code each server's tool names in a config file. Is there a better way?**

Ask the server instead. Model Context Protocol (MCP) clients discover available server primitives (tools, resources and prompts) with the `*/list` methods, and each primitive type has its own. This design allows listings to be dynamic, which matters because a server's available tools can change when new functionality appears or existing tools are modified.

For tools, the flow has three steps. The client lists the available tools with `tools/list`, provides them to a model, and executes the ones that the model calls with `tools/call`. Discovered resources and prompts are retrieved with `resources/read` and `prompts/get`.